**What actually ends up in my bucket with Enterprise Frontier Safeguards?**

Up to three categories of data can land in a customer-owned bucket, meaning the bucket in your own cloud account that Enterprise Frontier Safeguards (EFS, in beta) writes to:

1. **Sealed Safety Data:** prompts, responses, and model reasoning, which Anthropic encrypts in its own format.
2. **Transcripts:** readable copies of a prompt and its response, intended for your team.
3. **Safety Correspondence:** Safety Cases, Safety Notices, and the Safety Case Responses that you write. Prompts and responses never appear in this category.

Your bucket is always required for Sealed Safety Data. Whether Transcripts and Safety Cases must go there too depends on the platform.